# Four mistaken assumptions about the Anthropic PHP SDK

**"A failed Claude API call is sent once unless I write a retry loop."**
Retries are built in. With default settings the SDK makes up to two more attempts after the first, three in total. It does so for connection errors, timeouts, 5xx server errors and three specific statuses: 408 Request Timeout, 409 Conflict and 429 Too Many Requests.

**"The built-in retries can't be turned off."**
The `maxRetries` request option controls them. A value of 0 disables retries:

```php
use Anthropic\RequestOptions;

$client = new Client(requestOptions: RequestOptions::with(maxRetries: 0));
```

A single call can carry its own count. Adding `requestOptions: RequestOptions::with(maxRetries: 5)` to `$client->messages->create(...)` configures that request only.

**"An open stream waits forever for the next event."**
A stream that has started fails by default once 5 minutes pass without data. The `streamIdleTimeout` request option sets a different limit in seconds, through `RequestOptions::with(...)` on the client or on an individual request.

**"Calling `createStream` guarantees that events arrive one at a time."**
Delivery depends on the PSR-18 client, the standard PHP HTTP client that the SDK sends requests through. If that client buffers, the `foreach` loop over the stream receives all events in one burst at the end of the response. Installing Guzzle resolves this. So does passing a streaming-capable PSR-18 client in the `streamingTransporter` request option:

```php
use Anthropic\RequestOptions;
use GuzzleHttp\Client as GuzzleClient;

$myStreamingClient = new GuzzleClient(['stream' => true]);
$client = new Client(
    requestOptions: RequestOptions::with(streamingTransporter: $myStreamingClient),
);
```